A contract analysis service moves from the Claude API to Amazon Bedrock. Its alerting watches for 429 responses with the code `schema_compilation_rate_limit_exceeded`. When the service sends many different JSON schemas on Bedrock, requests fail with 529 and the alert stays silent.

The platforms report this case differently. With JSON outputs, the structured outputs feature that makes Claude's response follow a schema, the schema is compiled before Claude runs, and each organization has a share of compile time. Using it up normally produces a 429 `rate_limit_error` with that code. On Amazon Bedrock and on Claude Models on Google Cloud (Google managed), the response is a 529 error instead.

The developer updates the handling so that a 529 on those two platforms is treated as possibly meaning compile time ran out. The remedies are to retry later or to send fewer different schemas.